**Decision guide: planning an agent rollout**

These are the decisions in step 12, Plan the rollout, of the playbook that Anthropic's forward deployed engineering (FDE) team uses to bring enterprise agents into production. Step 12 opens Phase 5 (Sustain), the phase in which a signed-off agent is rolled out and kept working. Step 13, Maintain the agent, completes the phase, which, unlike the four before it, continues until the agent's retirement.

**How widely does the agent launch?** There are three options: all at once, for certain case types first, or through a time-boxed pilot.

**If the rollout is phased, which cases come first?** Start with the case types where the agent did best in production shadow mode, the earlier step in which it ran on live cases alongside the current process without its outputs being acted on. Widen the scope from there.

**How much human review is needed?** The FDE team says that most agents in regulated work launch with a person checking some or all of their output. They also launch with an agreement with the business and risk teams on the evidence that allows a move to reviewing smaller samples.

**How does the switch happen, and how is it reversed?** The team recommends planning the cutover before go-live, including cases already in flight. It also recommends a rollback trigger specific enough that whoever is on call can act on it without a meeting.

**Will people change how they work?** Training is not enough on its own, because an explanation of how the agent works often leaves working habits unchanged. Plan for change management, and tell each group of users why they should use the agent: what gets easier for them, what changes in their day, and what stays with them.